The 30-minute limit on Claude's authorization request governs whether your server may complete a connection in connector sign-up with Claude, a beta on Claude Platform. Your authorization server saves Claude's request with the current time when it arrives. If more than 30 minutes have passed by the time of the redirect, don't redirect, because Claude refuses it. Ask the person to connect again from Claude.